`x-ads-budget-pacing`, a read-only skill in the Claude marketplace plugin X Ads - Automations.app, has Claude work from actual spend and elapsed eligible days on X Ads (Twitter Ads). It projects the base case with this formula:

base-case end spend = average daily spend × remaining eligible days + to-date spend

The skill also compares required daily spend with recent delivery.